`/debug-zoom` is a slash workflow in the Zoom plugin, a partner-built Claude plugin kept in the GitHub repository anthropics/knowledge-work-plugins. Like the plugin's other slash workflows, it is implemented as a skill, and its definition lives at `partner-built/zoom-plugin/skills/debug-zoom/SKILL.md`. The skill debugs a broken Zoom integration in two moves: it isolates the point of failure, and it routes the user into the Zoom references that fit that failure. Its stated aim is to resolve the issue without wandering through the entire Zoom docs set.